**claude-tag-troubleshoot**

The claude-tag-troubleshoot plugin is a helper plugin in anthropics/claude-tag-plugins for configuring and debugging @Claude (Claude Tag) agents. The topics it covers are agent scopes, profiles, connections and the loading of plugins and skills. It follows the `skills/<name>/` layout that the repository's other plugins use, and what it ships is one slash command plus two documentation-only skills.